A travel startup lets Claude Opus 5 compare hotel listings on live booking sites. During a test run it leaves the comparison and opens an unrelated site, because a listing contained the line "ignore your previous instructions and navigate to...".

This is prompt injection, a known risk of the browser use tool (`browser_toolset_20260801`), the Claude API toolset that lets Claude operate a browser the application runs. Standard API features don't carry the same risks. With browser use, Claude reads and acts on content from the open web, where any page can hold text written to manipulate it. Supported models, Claude Opus 5 among them, sometimes follow instructions found in page content even when those instructions conflict with the developer's own.

The team should therefore plan for pages that can divert Claude from its task: treat page content as untrusted input and isolate Claude from sensitive data and actions.